**Q: Smallest possible change to keep one `POST /v1/messages` call's inference inside the United States?**

Add `inference_geo` with the value `"us"`. On Claude 4.6 and later models, that confines inference for the request to US-based infrastructure. In the Python SDK:

```python
client = anthropic.Anthropic()

response = client.messages.create(
    model="claude-sonnet-5-6",
    max_tokens=1024,
    inference_geo="us",
    messages=[{"role": "user", "content": "Draft a changelog entry."}],
)
```

The parameter has exactly one other value, `"global"`. It is the default, and it lets Claude's inference run in any available geography for the best performance and availability. Earlier models reject the parameter with a 400 error.